**The `Session is starting` note in agent view**

`Session is starting` is a note that Claude Code can show after you attach to a background session, that is, after you enter its full conversation. When you see it, wait for the supervisor, the background service that hosts these sessions, to restart the session's process. If you want a session to stay responsive, pin it in agent view with `Ctrl+T`. Agent view, opened with `claude agents`, is in research preview, so its keyboard shortcuts may change.